**We have two Anthropic organizations. Can Claude Code's login restriction allow both?**

Yes. `forceLoginOrgUUID` takes either a string holding one UUID or an array of strings holding several. This `managed-settings.json` lets in logins from either of two organizations and pre-selects neither:

```json
{
  "forceLoginOrgUUID": ["xxxxxxxx-xxxx-xxxx-xxxx-xxxxxxxxxxxx", "yyyyyyyy-yyyy-yyyy-yyyy-yyyyyyyyyyyy"]
}
```

The single-string form has an extra effect: from any settings file, Claude Code pre-selects that organization during a claude.ai or Claude Console login. Checking a login's organization happens only when the key is in a managed source. By default the key is unset, and accounts from any organization can log in.